Delete code artifact is the Compliance API endpoint that removes code artifacts in a Claude Enterprise organization. It is needed because deleting a claude.ai chat leaves two kinds of code artifact in place: those that Claude created in the chat, and those that a user created by sharing content from the chat. Each kind has to be removed separately from the chat itself.